A bootcamp graduate named Dele has been handed a small task in his first week: close out an old agent thread on `api.anthropic.com`. He has an API key in his environment and the URL written down, but he doesn't know where in the request the key belongs.

For Archive Session Thread, an endpoint in the Managed Agents beta of the Claude API, Anthropic's example sends the key as a bearer token in the `Authorization` header:

```bash
curl https://api.anthropic.com/v1/sessions/$SESSION_ID/threads/$THREAD_ID/archive \
    -X POST \
    -H 'Content-Length: 0' \
    -H 'anthropic-version: 2026-10-21' \
    -H 'anthropic-beta: managed-agents-2026-04-01' \
    -H "Authorization: Bearer $ANTHROPIC_API_KEY"
```

That header uses double quotes so the shell fills in `$ANTHROPIC_API_KEY`. This form applies to the Claude API host. The Claude Platform on AWS example signs with AWS credentials instead, and the Google Cloud (Anthropic managed) example takes its bearer token from `gcloud`.